# Questions about Claude Tag roles

Claude Tag is Claude working in Slack channels, for organizations on Team or Enterprise plans.

**I'm an Admin in our Claude organization. Can I set up Claude Tag?**
The built-in Admin role can't do the following:

- pair a Slack workspace
- manage access bundles, the packages of connections, repositories, domains, and plugins that Claude Tag uses
- open the Activity page or memory files
- set spend limits

An Owner does these. On Enterprise, managing access bundles is also open to a Claude Tag admin.

**Where are spend limits set?**
An Owner sets them on the Usage page.

**Must the Owner do all the administration personally?**
On Enterprise, an Owner has two ways to delegate. A Claude Tag admin, meaning a member who holds the `Claude Tag Admin` permission, administers most of Claude Tag. A channel manager takes on the setup of the particular channels assigned to them.

**Does anything change when a current Admin receives the permission?**
Yes. The permission belongs to a custom role, and changing the person's role to Custom removes them from the built-in Admin role. Add the other permissions they need as part of the same change.

**What can people with no administrative role do?**
Ordinary channel members work with Claude Tag from within the channel. Their tools are memory, routines, and the `Configure` page, reached from the `Configure` link in Slack. That page turns read-only for them if `Channel member edits` is set to `Block` on their workspace's page or the Slack page.